**Three jobs, three kinds of access**

Reading cluster logs, editing organization settings in claude.ai and trying a tool as a user are separate jobs when a Claude Enterprise MCP tunnel goes live. Log reading on Kubernetes belongs to the engineer. Adding the custom connector happens at **Organization settings > Connectors** and falls to an Owner, a role that includes the Primary Owner. Producing the test request is the task of an organization member, who clicks **Connect** to sign in before asking Claude to call a tool from that connector.